A portfolio company's finance lead sends over a workbook in which some figures are filled in by pressing a button that runs code. The fund's reviewer asks whether a formula check can really cover those numbers.

The audit-xls skill, part of the earnings-reviewer plugin in Anthropic's anthropics/financial-services repository on GitHub, treats this as a limit to disclose. Code of this kind is a VBA macro, a small program stored in the workbook. When an audited model uses VBA macros, the skill tells Claude to note any macro-driven calculations that can't be audited from formulas alone.

The reason lies in how the audit works: its checks examine formulas and data, looking for things like `#REF!` errors, broken cross-sheet links and inconsistent formulas. A calculation performed by a macro may not be visible there. The note tells the reviewer which calculations the formula audit could not cover.